A nurse is applying to a weekend course. The application is a PDF with blanks for her name, address and experience, followed by a line for her signature. She wants to finish the whole thing in one sitting.

Two commands of the PDF Viewer plugin, from Anthropic's anthropics/knowledge-work-plugins repository, divide the work. `/pdf-viewer:fill-form` fills PDF form fields interactively, with guided field-by-field completion and a live preview. `/pdf-viewer:sign` places a signature or initials image on the page.

Because each covers one part of the application, the tips for `/pdf-viewer:sign` suggest pairing it with `/pdf-viewer:fill-form` for complete form workflows. The nurse uses one for the blanks and the other for the signature line, then exports the annotated PDF from the viewer toolbar. Her signature there is an image, not a certified or cryptographic digital signature.